The comps-analysis skill in Anthropic's anthropics/financial-services repository warns about a merged-cell pitfall in Office JS, the API used inside an Excel Office Add-in. Calling `.merge()` and then setting `.values` on the merged range throws `InvalidArgument`, because the range still reports its pre-merge dimensions. The skill's fix is to write the value to the top-left cell alone, then merge and format the full range:

```js
ws.getRange("A1").values = [["TECHNOLOGY — COMPARABLE COMPANY ANALYSIS"]];
const hdr = ws.getRange("A1:H1");
hdr.merge();
hdr.format.fill.color = "#1F4E79";
hdr.format.font.color = "#FFFFFF";
hdr.format.font.bold = true;
```